Logging in with organization-admin rights under the everyday `ant` CLI profile would let ordinary commands run with elevated access. To prevent that, the `org:admin` OAuth token for Anthropic's Admin API gets a profile of its own. Before the login, record which profile `ant profile list` marks with `*`. After it, set `base_url`, since an existing profile holds on to the base URL from its first login. The separation comes from `--profile admin`:

```bash
ant profile list   # the active profile is marked *
ant auth login --profile admin --scope "org:admin" --base-url https://api.anthropic.com
ant profile set base_url https://api.anthropic.com --profile admin
```